A 401 `authentication_error` from the Claude Compliance API leads either to replacing the key or to re-enabling it. Replacement is required in three cases: the key was deleted, which cannot be undone; the key has expired, which happens to Console Admin API keys past their expiration date; or the stored copy of the secret is wrong, since the full secret is shown only once. Re-enabling is sufficient when the Compliance Access Key or Admin API key was only disabled.